# One Workload, Four Price Tags: A Back-of-Envelope Estimate for Claude

A monthly workload on the Claude API of 50 million input tokens and 5 million output tokens costs very different amounts on Anthropic's four latest models. Base prices are per million tokens (MTok), and Batch API requests are billed at half of them.

| Model | Input / output per MTok | Month at base price | Month via Batch API |
| --- | --- | --- | --- |
| Claude Fable 5.2 | $8 / $40 | $600 | $300 |
| Claude Opus 5.6 | $4 / $20 | $300 | $150 |
| Claude Sonnet 5.6 | $2 / $10 | $150 | $75 |
| Claude Haiku 5.5 | from $0.10 / from $0.50 | from $7.50 | from $3.75 |

The first three rows form a ladder in which each step halves the bill. The Haiku 5.5 figures are starting prices, so they are a floor.

Prompt cache reads follow a separate, model-specific rule. They cost 2.5% of the base input price on Fable 5.2 and Fable 5.1, 5% on Opus 5.6, Opus 5.5, Sonnet 5.6 and Sonnet 5.5, and 10% otherwise. A million cached tokens therefore costs $0.20 to read on both Fable 5.2 and Opus 5.6, and $0.10 on Sonnet 5.6.

Price alone does not pick the row. Opus 5.6 is the recommended first choice for most workloads. Fable 5.2 is for demanding reasoning and long-horizon agentic work, or for cases where evals on Opus 5.6 at higher effort still miss the bar. Sonnet 5.6 offers the best combination of speed and intelligence, and Haiku 5.5, the fastest, serves high-volume, latency-sensitive classification, extraction and routing. An organization that uses zero data retention should review the data retention requirements before selecting Opus 5.6 or Fable 5.2.